**Do our connector rules still hold once a conversation moves into the cloud sandbox, or does the sandbox police itself?**

They hold, and the sandbox isn't what enforces them. In the new unified Claude experience on Enterprise plans (Chat and Cowork unified in admin settings), connector policies are enforced by Anthropic outside the sandbox, on every connector call. That covers the Blocked policy, the Needs approval policy, and per-role restrictions, all of which you set in Organization settings. Look over these policies before turning the experience on, since connectors are among the settings the recommended rollout has you review first.